**It's my first week at the clinic. The appointment letter from /legal-clinic:client-letter looks finished, so can I just mail it myself?**

Not without supervisor approval. The client-letter skill, in the legal-clinic plugin of Anthropic's claude-for-legal repository, describes its output this way: "This is a student draft for supervising-attorney review, not a final letter." The skill's reason is that sending the letter has legal consequences for the client and may constitute legal advice or communication on the client's behalf. It says that a licensed supervising attorney reviews, edits and signs off before the letter leaves the clinic, and it tells students not to send without supervisor approval.